Whatever the MCP Inspector's `mcpdo` connection daemon (Inspector v2) prints to standard error ends up in a file that only its owner can read and write, with mode `0600`. Each new start of the daemon recreates this file, which means that output from an earlier run is gone once a fresh daemon launches. The file is `mcpdod.log`, found in the daemon directory next to the lock and token files of the `mcpdod` process.